**Claude Fable 5.2, Claude Mythos 5.2, Claude Opus 5.6 and Claude Sonnet 5.6 as readers**

Claude Fable 5.2, Claude Mythos 5.2, Claude Opus 5.6 and Claude Sonnet 5.6 all read `thinking` blocks produced by Claude Opus 5.5 and by Claude Sonnet 5.5. A switch from Claude Opus 5.5 to Claude Fable 5.2 was observed on the Claude API on 2026-11-25 and returned `[]`, so no block was dropped. Claude Fable 5.1 and Claude Mythos 5.1 cover less: they read Claude Opus 5.5's blocks but not Claude Sonnet 5.5's.